A dashboard isn't the only way to present company numbers with Claude Data, the feature that builds results from a connected warehouse or app. For a written summary of the numbers, the format to ask for is Visual analysis. For a brief video that takes viewers through them, it is Visual short. A story that the reader scrolls through is called a Scrollyteller.